# Worked example: translating five settings updates from the Claude Compliance API

Suppose these entries were collected from the `updates` arrays of `ClaudeOrganizationSettingsUpdated` activities returned by `GET /v1/compliance/activities`. The values are illustrative.

```json
[
  {"type": "artifact_listed_by_default_enabled", "previous_value": false, "current_value": true},
  {"type": "artifact_listed_by_default_since", "previous_value": null, "current_value": "1970-01-01T00:00:00Z"},
  {"type": "artifact_badges_enabled", "previous_value": true, "current_value": false},
  {"type": "artifact_personalized_recommendations_enabled", "previous_value": false, "current_value": true},
  {"type": "claude_security_manage_all_projects_enabled", "previous_value": false, "current_value": true}
]
```

**Entry 1.** The setting that lists artifacts shared across the organization by default went from off to on.

**Entry 2.** This type is the companion of the first and records the time from which such artifacts are listed by default. Its values are date-time strings. The null on the left means that no time had been set. Artifacts created before the `current_value` time are not listed by default, and the value 1970-01-01T00:00:00Z covers all of them. With a later time, artifacts created earlier than it would have been left out of the default listing.

**Entry 3.** Achievements was turned off. That setting shows members achievements and rankings for the artifacts shared across the organization, and the feed names it `artifact_badges_enabled`.

**Entry 4.** The setting that recommends organization-shared artifacts to each member was turned on.

**Entry 5.** This change belongs to Claude Security rather than artifacts. "Manage all projects" was enabled, and it applies to members who have "Triage all projects". Those members may now also manage every project in their workspace, archived projects and projects not shared with them included, and they may change any project's owner.